`max_items` is an optional Number argument of `anthropic_beta_vaults`, the data source that lists vaults in the Anthropic Terraform provider. It sets the maximum number of items to fetch. Two cases remove the limit: when the argument is unset, and when it is 0, the data source fetches all items. The block below fetches at most 10 vaults.

```hcl
data "anthropic_beta_vaults" "some" {
  max_items = 10
}
```